A volunteer who runs a neighborhood book club wants to collect members' reading preferences. She already uses Claude and would like help producing a form without building it field by field herself.

One option is Tally, a plugin listed in the Claude marketplace at claude.com/marketplace/plugins/tally. Its tagline is "Create beautiful forms," and the listing gives its purpose as creating Tally forms faster with AI. That matches her goal, since the thing she needs is a form and she wants to spend less time making it.

To get it, she opens the Tally page in the Claude marketplace and uses the "Add to Claude" link, which opens in a new tab. The same page names the tools the plugin offers, including `create_new_form` and `publish_form`.